Having built chat features elsewhere, the developer of a wedding toast writer for iPhone starts the live text display with an empty buffer and code that glues each arriving piece onto the end.

That buffer isn't needed with Claude for Foundation Models, the beta Swift package that drives Claude through Apple's `LanguageModelSession` on iOS, macOS, visionOS and watchOS 27 (all in beta). `session.streamResponse(to:)` delivers the response incrementally, but every element is a cumulative snapshot: `partial.content` holds the whole response so far, not a delta containing only the newest text. Appending snapshots would repeat the opening of the toast again and again. The app should replace the displayed text on each pass of a `for try await` loop:

```swift
let stream = session.streamResponse(to: "Draft a short toast for my sister's wedding.")
for try await partial in stream {
  displayedToast = partial.content
}
```